On a laptop, a food-truck ordering bot remembers that the customer wanted no onions. Deployed as a function that starts a fresh process for each incoming text, it forgets.

The bot uses the Python SDK helper for message threads (beta) on the Claude Messages API, created with `client.beta.messages.thread(...)`. That helper keeps the full conversation in memory for as long as the helper object exists and saves it nowhere else. When the process ends, the helper's copy goes with it.

A conversation that must outlive the process needs a copy kept by the application, so the bot should store each customer message and each Claude reply in its own storage. The server-side thread is no substitute, because it is short-lived and best-effort. With a saved history, the bot can send the full conversation, `system` and `tools` in a new request with `"thread": {"type": "create"}`.